**Q: In long Claude Cowork sessions, Claude Fable 5's writing gets clipped and I lose the thread. Can I change that, or better yet make it sound like me?**

Both are possible. Anthropic notes that Claude Fable 5 has writing defaults, such as a more terse or hard-to-follow style in longer sessions. You can adjust voice, tone and style by prompting or through your project instructions, with a line like "use plain, straightforward, direct language."

For documents that need a specific voice, use connectors or existing files to have Claude read your past writing and save what it finds as a skill it can call on for similar work later. If you use memory, check occasionally what Claude has saved about your writing preferences.